**Q: Can I allowlist a few safe actions so the On-Call Kit's agent rolls back deploys itself?**

No. Anthropic's On-Call Kit does no auto-mitigation and has no allowlist to widen. The agent is read-only toward every system it monitors; its only outputs are messages, log entries, the opt-in weather report page, proposed PRs and pages.

Proposing is fully in scope. A diagnosis may end with a paste-ready flag-ramp plan or an opened revert PR, but executing either is a human act. Once the human acts, Claude verifies, watching the metric land back at baseline at each ramp step. A team that wants automated mitigation should build it outside the kit as its own system, with its own review and its own named owner.